**Our staging and production apps share a pile of Claude API keys, and I can't tell which project is which. Does the Console have any concept of projects?**

The feature for this is Workspaces, which Anthropic added to the Developer Console on September 10, 2024. At that release, Workspaces covered four needs: grouping API keys, tracking usage by project, setting custom spend or rate limits, and controlling access with user roles. For your setup, staging keys would be grouped in one workspace and production keys in another, so usage is tracked separately for each. You could then set a custom spend limit on staging and use roles to control who has access.